Hosts can prevent participants from sharing, so the Zoom Video SDK for Web example in the partner-built Zoom plugin confirms permission before attempting a share. It throws in two cases. One is a disabled share, which the example infers when `stream.getSharePrivilege()` returns 0. The other is a share locked by the host, detected when `stream.isShareLocked()` returns true.

```javascript
if (stream.getSharePrivilege() === 0) {
  throw new Error('Sharing not allowed - host has disabled it');
}
if (stream.isShareLocked()) {
  throw new Error('Sharing is locked by host');
}
```